**Claudeforce: what is it?**

Claudeforce is how Salesforce and Anthropic deepened their partnership in August 2026. It brings Salesforce's data, workflows, business logic, and governance directly into Claude, according to Anthropic's Salesforce case study, originally published Oct 26 2026. It followed the October 2025 step in which Salesforce named Claude a preferred model for Agentforce 360 and the first model fully contained inside its trust boundary. Claudeforce launched with Salesforce in Claude, a plugin with 37 prebuilt sales skills.